Budget planning for a Claude API integration has to account for a monthly ceiling on cost. Every usage tier, meaning each level into which the API's limits are organized, comes with such a ceiling, and the API enforces it to prevent misuse and manage capacity. The term for this maximum monthly cost of API usage is the spend limit.